An in-place upgrade from Claude Pro, Max, or Ultra to the Team plan automatically cancels the individual subscription when that subscription was bought directly from Anthropic. The user receives a prorated refund for the unused portion of the billing period. Anthropic issues it about 24 hours after the Team payment goes through, and depending on the bank, several more business days can pass before it appears on the statement. Users who check "Keep your personal account separate" during the upgrade keep their personal subscription active instead.